**Comparison: the baselines customers used for Claude Sonnet 5.5 and Claude Fable 5.1**

Customer testimonials on Anthropic's Claude Platform page often measure a new model against a baseline, meaning the earlier model or prior result it is compared with. Five of them are set side by side here, each as the customer reported it.

| Product or test | Model tested | Baseline | Reported result |
|---|---|---|---|
| Offline Slackbot evals | Sonnet 5.5 | Sonnet 5 | Better on almost all evals, in fewer steps, with about 14% fewer output tokens and no prompt changes |
| Bits Investigation incident evals | Fable 5.1 | Opus 5 | Stronger reasoning, and successful diagnosis of the most complex production incidents tested |
| Devin | Fable 5.1 | Fable 5 | Matched or edged it out at a lower cost per task |
| Blind tests of writing | Fable 5.1 | Fable 5 | The speaker preferred Fable 5.1's writing and output |
| A research suite | Fable 5.1 | Other models and human researchers | New best scores, with one task well above the previous plateau |

Several details sit behind the rows. The Bits Investigation customer checks its agent's root cause analyses of real production incidents against causes its engineers identified. Although the Devin customer tested against Fable 5, the traffic it said it was moving to Fable 5.1 on launch day was Opus 5 traffic, and it credited new cache read pricing with making a Fable-class model economical, starting with code review.

The writing verdict comes from a testimonial that also discusses Canva Code, and it calls the writing "more understandable, more meaningful" and better at following the customer's writing guidance. On the research suite, the jump came from a novel solution along a completely different axis than that customer had seen before.